The morning after a fundraising luncheon, a university alumni director has to tell the dean how it went. He wants turnout, money raised and a few details about what attendees asked for, gathered in one place.

The RSVPify connector for Claude can generate a custom report or wrap-up for an event. RSVPify is an event operations platform, and its Claude marketplace listing offers this sample request: "Give me a wrap-up for the Leadership Summit – attendance, top registration questions, dietary requirements, and revenue"

The prompt names the event and then lists the four things wanted: attendance, top registration questions, dietary requirements and revenue. The director can swap in the name of his luncheon and ask for the same items. Generating reports is among the tasks that the listing says can be done without leaving the conversation with Claude.